**Worked example: choosing a minimum SDK version for a code-audit agent**

A team is planning a code-audit agent on the Claude Agent SDK for TypeScript and wants the oldest SDK version that covers its requirements. Each requirement is matched to the release that introduced it.

1. *The result must be machine-readable.* Structured outputs, which let agents return validated JSON matching the developer's schema, arrived in 0.1.45.
2. *The team uses Microsoft Foundry.* Support for it was also added in 0.1.45.
3. *The agent may only read files.* The `tools` option from 0.1.57 sets the exact built-in tools, and an array acts as a strict allowlist:

```ts
tools: ['Read']
```

The alternatives do not suit this job. `tools: []` disables every built-in tool, and `tools: { type: 'preset', preset: 'claude_code' }` supplies all the default ones. Leaving the option out keeps all built-in tools available, with `disallowedTools` as the filter.

4. *Reviewer subagents must be defined in code.* The `agents` option from 0.1.0 defines subagents inline, without depending on the filesystem.
5. *Each reviewer needs its own `skills` and `maxTurns` settings.* Custom agent definitions gained both options in 0.2.10.
6. *The app lists available skills, passes plugins and uses the budget flag.* `SDKSystemMessage` received a `skills` field with the list of available skills in 0.1.25, `Options` received a `plugins` field in 0.1.27, and the `--max-budget-usd` flag came in 0.1.30.

The highest version in the list is 0.2.10, so that is the minimum. Without requirement 5, the minimum would fall to 0.1.57. Note that `skills` appears in two places: on `SDKSystemMessage` it reports what is available, and on a custom agent definition it is a configuration option.